The Claude Security plugin, Claude Code's vulnerability scanner for codebases, can run in three places:

* **A Claude Code session**, using whichever models you have access to in Claude Code.
* **Your shell**, through the `claude-security` command.
* **GitHub Actions**, where you add the plugin's job to scan pull requests.

Where the scan runs decides whose account it counts against. Session and shell scans count toward your own usage. A scan in GitHub Actions counts toward the account that owns the job's model credential.